**Looking up an organization's project tag keys in Go**

An organization's project tag keys can be read singly, at GET /v1/organizations/apps/project_tag_keys/{project_tag_key_id}, or as a list, at GET /v1/organizations/apps/project_tag_keys. The Anthropic Go SDK maps those two requests to the beta methods `Get` and `List` on `client.Beta.Organization.Apps.ProjectTagKeys`. No method for creating, updating or deleting a key exists directly on that service.

```go
var query anthropic.BetaOrganizationAppProjectTagKeyGetParams
key, err := client.Beta.Organization.Apps.ProjectTagKeys.Get(ctx, projectTagKeyID, query)
// key: *anthropic.BetaProjectTagKey

var params anthropic.BetaOrganizationAppProjectTagKeyListParams
page, err := client.Beta.Organization.Apps.ProjectTagKeys.List(ctx, params)
// page: *pagination.PageCursor[anthropic.BetaProjectTagKey]
```